**What does the MCP Enterprise group do?**

The Enterprise Interest Group (Enterprise IG) is a community group of the Model Context Protocol (MCP) project. It identifies and documents the requirements gaps that enterprises run into when they deploy MCP in production. As adoption grows in regulated industries and large organizations, teams keep meeting the same gaps, which the protocol does not yet address: authentication integration, identity propagation, audit and compliance, gateway behavior, scalability and resilience, and configuration management. Its group type is Interest Group, which means it describes those gaps and passes them on, while concrete specification changes are driven through the appropriate Working Groups.